**Doesn't the Datadog connector for Claude have a tool for creating incidents?**

Not among the tools it lists. The Datadog connector on Claude's marketplace has two incident tools, `search_datadog_incidents` and `get_datadog_incident`. By name, one is a search across incidents and the other gets an incident, and neither is a create or edit tool. You may be thinking of notebooks: the only tools among the connector's 24 whose names begin with create or edit are `create_datadog_notebook` and `edit_datadog_notebook`. For incidents, the two names to remember are the plural `search_datadog_incidents` and the singular `get_datadog_incident`.